`save`, the call that writes a session record back in a service shell built on `anthropics/commerce-agents`, is not something routes invoke. The request dependency writes the record back when the request ends, and `stream_turn` does so when the stream ends. The exception, noted by the commerce-builder plugin's `/scaffold-commerce-agent` command, is code that holds a record outside a request, such as a fan-out or seeding, which has to call `save` itself.